Handoffs read more easily when they lead with the main points, avoid labels coined mid-task, and stand alone for a smart reader who lacks context. A system prompt can ask Claude Fable 5.2 for this, including a named style:

```text
Write mostly in the style of ASD-STE100 Simplified Technical English: short sentences, one idea per sentence, active voice, and consistently using the same word for the same thing.
```

That sentence belongs to Anthropic's suggested "Communicating clearly" section, which also limits bullets to lists of separate items, favors paragraphs where ideas connect, and wants brevity without losing needed context. Tailor it to your audience and product.